# Code review: key handling and tool failures in a Kotlin MCP client

This review covers a change to a Kotlin Model Context Protocol (MCP) client based on the tutorial chatbot, which lets Claude call the tools of an MCP server. The submitted code contained these two fragments:

```kotlin
val client = MCPClient("your-api-key-goes-here")
```

```kotlin
ToolResultBlockParam.builder()
    .toolUseId(toolUse.id())
    .content(result.content.filterIsInstance<TextContent>().joinToString("\n") { it.text })
    .build()
```

**The key is hardcoded.** Supply `ANTHROPIC_API_KEY` through an environment variable. API keys and other secrets belong in `local.properties`, environment variables or a secret manager. For local development, use a `.env` file with a suitable `.gitignore` rule.

```kotlin
val apiKey = System.getenv("ANTHROPIC_API_KEY")
val client = MCPClient(apiKey)
```

**The failure flag is dropped.** Here `result` is what `mcp.callTool` returned. A tool that fails does not throw; its result has `isError` set. Inspect `result.isError` on every result and pass it to Claude:

```kotlin
ToolResultBlockParam.builder()
    .toolUseId(toolUse.id())
    .content(result.content.filterIsInstance<TextContent>().joinToString("\n") { it.text })
    .apply { if (result.isError == true) isError(true) }
    .build()
```

**Exceptions need their own handling.** The flag covers tools that report a failure. Where an external tool call or API call can throw, put it inside `try-catch`, and deal gracefully with network timeouts and connection problems. Use Kotlin's type system to make error cases explicit, and write error messages that are clear and meaningful.

**External data is accepted unchecked.** Validate every external response so that unexpected or unsafe data is not used. Take care with permissions and trust boundaries whenever tools are involved.